A developer at a freight broker is drawing a data-flow diagram for a dispatch assistant. The assistant's tools live on an internal Model Context Protocol (MCP) server, and a colleague asks which arrows cross to Anthropic.

In Claude Managed Agents (beta), when a worker in a self-hosted sandbox wraps an MCP server as custom tools (tools your own code runs), Anthropic receives three things:

- The tool definitions that you declare on the agent.
- The input of each call, such as the load number being looked up.
- The result that your worker posts back.

The MCP session itself runs between the worker and the server on your network, and the server accepts no inbound connection from outside. Whatever a tool returns and the worker posts, such as a carrier's rate, does reach Anthropic, so it belongs on the diagram.